**Questions and answers on controlling unified Claude in Claude Desktop**

These answers concern current versions of Claude Desktop used through Amazon Bedrock, Google Cloud, or Microsoft Foundry.

*What is being switched on or off?*
Unified Claude brings chat and Claude Cowork together in Claude Desktop. Users get one message box and write in it directly, with no need to select chat or Cowork beforehand.

*Do users lose sight of their past work when unified Claude is on?*
No. The sidebar keeps the chats and the Cowork tasks that a user had before.

*Which tool does an admin use to control it?*
There are two routes. In the Enterprise Admin Console, the control is a switch labeled Unified Claude. Outside the console, the control is a configuration setting called `desktopHome`, which an admin delivers through MDM (mobile device management) or a bootstrap server.

*What does setting `desktopHome` to `off` do?*
It turns off both halves of unified Claude, so chat goes away and Cowork goes away with it. Claude Code is left in place.

*When does `off` fit?*
The value suits an organization that wants its users to keep Claude Code while having neither chat nor Cowork in Claude Desktop. An organization that still wants chat should note that `off` removes it.